**New to Zoom here. My iOS video app is acting strange. What should I verify before anything else?**

Start with the integration surface, meaning which Zoom product the app is actually built on. That is the first check in the Video SDK iOS preflight runbook of the partner-built Zoom plugin in Anthropic's knowledge-work-plugins repository. Confirm that the app is a Video SDK custom session flow for iOS and not a Meeting SDK integration. Next, verify that the app's UI and state are driven by session events rather than meeting semantics. If the app runs on a wrapper platform, the runbook adds one more requirement: check that the JS/native bridge stays synchronized.